**Preserved-thinking betas across Claude platforms**

The preserved-thinking betas, such as `thinking-binding-controls-2026-08-01`, relate to the check that replayed `thinking` blocks match their conversation on models like Claude Fable 5.2. Platforms that offer these betas use the same names but accept them in different ways. Identify the platform your code targets: the Claude API, Claude Platform on AWS, Amazon Bedrock, Google Cloud Vertex AI or Microsoft Foundry. Then confirm availability and how to pass the beta in that platform's own documentation.